**Why Claude skips a file in an MCP skill**

A file that the MCP server left unlisted, or whose bytes differ from what was listed, goes unused even after Claude has loaded the skill. So the server reports each file in the skill's folder exactly once, counting `SKILL.md` itself. A report consists of an address like `skill://pdf/templates/form.md` in `uri`, the number of bytes in `size`, and `sha256:` plus 64 lowercase hex digits in `digest`. The value `"dynamic"` must not be sent. All of this goes in the `resources` array of the skill's `skills/list` entry.